Something has to take the screenshot and perform the click that Claude requests during computer use. A VNC client or xdotool can do it, wrapped in code the developer writes. Methods like `screenshot` or `left_click` in a subclass of the computer toolset (beta, in Anthropic's TypeScript SDK and Python SDK 1.12.0 or later) can then each be a single line delegating to that wrapper, the backend, which comes from the developer rather than the SDK. Treat the minimal VNC example for Python and TypeScript as a starting point only, not as production code.